The `openshell-sandbox` skill, a setup walkthrough for NVIDIA OpenShell with Claude Managed Agents, tells Claude not to loosen the sandbox policy to make an error go away. The first session runs five test commands, and three of them are supposed to fail. The skill names two policy settings to keep as they are:

- `enforcement: enforce`
- `compatibility: hard_requirement`

Its reason is that the defaults for both settings let violations through.